A teacher plan should name exactly what students find on their worksheets, in the same order. For that reason one row of the tier table is filled in only after each group's student material is final: every printed task goes in by name, along with add-ons for that tier alone, the exit ticket, the early-finisher anchor task and the Reflect prompt, within 40 words. Task text is not repeated, supports offered "on request" and dropped organizers stay out, and cells are never copied between tiers. This is the Worksheet tasks row in the ELA plan of `k12-lesson-differentiation`.